For members to use the skills in a newly uploaded plugin version, the server has to register them with claude.ai. Sometimes the Claude Plugins API stores the files and then does not complete that registration. An upload to a pinned plugin never reports this; only uploads to unpinned plugins can. The response in that situation is a `503` whose `error_code` is `registration_pending`.